Each time Jonas, a product manager, has Claude prepare his meetings in the browser, he gets asked to approve access to the same familiar websites. A teammate says she sees fewer of these requests, and he wants to know why.

In Claude in Chrome, the extension through which Claude interacts with web pages, whether Claude asks for permission before visiting new sites depends on the user's permission mode, so two people can have different experiences. Jonas can also grant site-level permissions for websites he trusts. Claude then works on those specific domains without repeated approvals. Since his prep routine moves between Google Calendar and Gmail, those are the sites he would consider. The grant covers only the domains he chooses; for other new sites, his permission mode still determines whether Claude asks.